**One place to work across R&D, clinical and regulatory systems**

Life sciences teams spread their daily work over many data sources, tools and systems, with some serving R&D, others clinical operations and others regulatory affairs. Moving back and forth among them is the problem that Claude for Life Sciences is built to remove. Anthropic's offering links Claude to those systems and adds capabilities specialized for researchers and organizations in the field. Its aim is to shorten the path from discovery to approval while the work stays rigorous and traceable.